# File briefing: what Step 4 of the clinical-trial-protocol skill reads and writes

Step 4 of the clinical-trial-protocol skill in Anthropic's life-sciences repository takes its inputs from files left by earlier steps and stores its results in files too. Most sit in the `waypoints/` directory.

**Protocol text coming in.** Sections 1-5 arrive in `waypoints/02_protocol_foundation.md`, which Step 2 produced. Sections 6-7 arrive in `waypoints/03_protocol_intervention.md`, which Step 3 produced.

**JSON files coming in.** Three are required. `waypoints/01_clinical_research_summary.json` is one of them. `waypoints/intervention_metadata.json` has to include the `protocol_template` field from Step 2. `waypoints/02_protocol_metadata.json` has to show `step_3_status: "completed"`.

**The script.** The one required file outside `waypoints/` is `scripts/sample_size_calculator.py`, used for the sample size calculation.

**The gate.** Claude's first instruction in Step 4 touches three of these files. It is to read `step_3_status` from `waypoints/02_protocol_metadata.json`, verify that the value is "completed", and verify that the Sections 1-5 file and the Sections 6-7 file both exist. If Step 3 is not complete, the skill has Claude show an error and exit. The error reports the current status and ends with the line "Please complete Step 3 first to generate intervention details (Sections 6-7)."

**Protocol text going out.** Step 4 creates `waypoints/04_protocol_operations.md` and places Sections 8-11 in it. A second write follows, in which all protocol sections are concatenated into `waypoints/02_protocol_draft.md`. A reader who wants only the Step 4 material opens the operations file, and a reader who wants every section together opens the draft.